**What happens to a Managed Agents session when a turn is refused?**

*I'm following the events of a Managed Agents session, and I'm curious what a safety stop looks like there. Does the agent keep working on the turn? Which event tells me about it?*

The refused turn ends, and the session goes idle. You see this as a `session.status_idle` event in the session's stream, and that event is where you detect the refusal. Inspect two fields on it, `stop_details.type` and `stop_reason.type`, and count the turn as refused when either one is `"refusal"`.

This differs from the Messages API, where refusal details arrive on the `message_delta` event. In Managed Agents, streaming refusals are always on. Support is in beta on the Claude API and Claude Platform on AWS, for all models.